**When Claude Code can't swap in your organization's marketplace**

Replacing your plugin marketplace (a catalog of plugins) with the one your organization declares in managed settings requires Claude Code to reach the declared source. If that source is unreachable, the replacement doesn't happen. Two steps clear the problem: get access to the declared source working again, and open a new interactive session. Ask an administrator first if you aren't sure which source was declared. Claude Code signals this state with the message `Marketplace "<name>", which managed settings declare, stands from another source and cannot be taken back while its declared source is unreachable`.